A checklist at an appointment-reminder company lists three linked Anthropic organizations and one line beneath them: "Sign once, done." All three are set to **Customer use** in the Verification Portal, and one of them is HIPAA-ready. The team plans to offer its business clients, its end customers, zero data retention (ZDR).

The checklist overstates the coverage. When a company's organizations are linked in the portal, an admin accepts the end-customer ZDR terms a single time, and does so in an organization on the Claude API. That acceptance extends to each linked organization set to **Customer use**, with one exception: HIPAA-ready organizations are left out.

For the reminder company, the signature covers two of the three organizations. The HIPAA-ready one should not be counted as covered, even though it is linked and carries the same setting. A linked organization that isn't set to **Customer use** would also fall outside the stated coverage.